# Putting `CMA_SANDBOX_WORKSPACE_KEEP` back after a rollback

In a Docker Compose deployment of self-hosted Claude Managed Agents, `CMA_SANDBOX_WORKSPACE_KEEP` sets the limit for idle cleanup, the feature that deletes an idle session's `/workspace` files. A rollback sets it to `0`. Follow these steps only when you run a release later than 0.17.x and, if you restored a database backup, your usual idle limit has passed since then.

1. **Save files.** Copy whatever you want to keep. The days that cleanup was off count toward idle time, so all sessions beyond the limit can lose their `/workspace` files minutes after you apply it.

2. **Clear three variables** in the terminal that you use for Compose. If they stay set, Compose hands their values to your server, and the server uses them for model calls.

   ```bash
   unset ANTHROPIC_BASE_URL ANTHROPIC_API_KEY ANTHROPIC_AUTH_TOKEN
   ```

3. **Describe your stack.** When it uses extra Compose files, name all of them in `COMPOSE_FILE`. The list must also contain `docker-compose.yml` and, if you have one, `docker-compose.override.yml`. When the stack has a custom project name, export that name as `COMPOSE_PROJECT_NAME`.

   ```bash
   export COMPOSE_FILE=docker-compose.yml:docker-compose.egress.yml
   ```

4. **Edit `.env` for the release that is running.** Set `CMA_SANDBOX_WORKSPACE_KEEP` to the value that you wrote down before the rollback. If the line didn't exist until you added it, delete it, and the default limit of 7 days applies.

5. **Wait for all sessions to stop running.** The command in the last step stops any running sandbox.

6. **Apply the change** from that release's Compose directory:

   ```bash
   docker compose up --build -d
   ```